The cofounder of an eight-person game studio keeps a wiki page telling everyone how to configure Claude Code, and half of the team never follows it. She wants one shared configuration and one company login, and she wants to start this week by signing up on her own.

Claude for Teams matches that need. It is self-service and best suited to smaller teams that need to get started quickly. The plan includes collaboration features, admin tools, single sign-on (SSO) and billing management. It also includes server-managed settings, which provide organization-wide Claude Code configuration and can take over the job of her wiki page. Team members get Claude Code and Claude on the web under the same subscription, with no infrastructure to set up. Domain capture, role-based permissions and compliance API access are not part of Teams; Claude for Enterprise adds those.